**Q: My agent saved something wrong. How do I remove that one entry without getting rid of the whole store?**

Delete the individual memory by ID. A Claude Managed Agents memory store (a beta feature that persists agent information between sessions) contains separate memories, and each can be removed independently. The Python SDK call takes the memory ID first and the store ID as a keyword argument:

```python
client.beta.memory_stores.memories.delete(
    mem.id,
    memory_store_id=store.id,
)
```

The memory's versions, which are the immutable records created by each change, are not deleted along with it, because they belong to the store. If the entry only needs correcting, `client.beta.memory_stores.memories.update()` changes its content in place.